**When a type check gets in the way in the Anthropic Ruby SDK**

A contributor stuck on a type error might loosen a signature to `untyped` or `T.anything`, lower a file's `# typed:` level, or compare an enum value as a plain string. Such shortcuts are sometimes unavoidable, yet they usually mean the code wants a different structure. Better fixes include narrowing values by class, leaving coercion to the converters, and writing exact `@param`/`@return` documentation and exact rbi and rbs types. This advice comes from the anthropic-sdk-ruby repository's CLAUDE.md, whose rule on the matter is "Type safety comes first."